A customer success lead at a software company notices that two account reviews rate the same customer differently. The data team wrote an official customer health score in Python, but people keep approximating it from memory when they work with Claude.

The Databricks Functions Server connector for Claude addresses this. It lets Claude run Unity Catalog functions, which are custom Python or SQL functions that an organization has created in Databricks for calculations, data transformations, or calls to external APIs. If the health score exists as such a function, the lead can ask Claude to apply it to each account, and Claude executes the team's own logic, so the proprietary metric is applied uniformly across analyses. The Functions Server is added to Claude as its own connector. When she signs in with her own Databricks account, Claude can execute only the functions that account has permission to use.